A support engineer asks Claude Code to investigate an enormous server log. The conversation is summarized, fills up again at once, and is summarized again. After a few rounds, Claude Code stops and shows an error. She suspects a crash.

The stop is deliberate. Claude Code normally handles a filling context window through auto-compaction, which condenses the conversation into a summary. When a single file or tool output is so large that context refills immediately after each summary, compaction makes no progress. In that case Claude Code gives up auto-compacting after a few attempts and shows a thrashing error instead of looping. The error points to one oversized input, here most likely the log file. Running `/context` shows what is using space in the window.